**Getting past one-word searches**

Samuel, a social worker, typed "housing" into Claude while looking for referral partners for teenage clients. The results had little to do with young people.

Three habits improve results from the Candid connector, which is in beta for paid Claude plans and searches Candid's nonprofit and foundation data.

First, describe the work instead of giving only keywords, as in "organizations helping homeless youth find permanent housing."

Second, combine several filters in one request. "Healthcare nonprofits in Texas with Platinum transparency seals" joins a subject, a location, and Candid's seal for the most comprehensive information.

Third, ask follow-up questions. Samuel can write "Tell me more about" with an organization's name, or ask "Are there similar organizations in other states?" when a client is moving away.